**Retrying after a failed attempt to add plugin folders**

After an attempt to load new plugin folders into a running TypeScript Agent SDK session is rejected, not one of those folders has joined the session. The existing plugins stay in place if the cause was a malformed entry or relative path, an administrator's `disableSideloadFlags` managed setting, or a failed sandbox rebuild. On the next try, supply the folders once more in the `addPlugins` list given to `reloadPlugins()`, an option available from Agent SDK v0.3.301 and Claude Code v2.1.301.